# The `status` field on tool results in the Claude Messages API

An application reports the outcome of a tool call to Claude in a `tool_result` block. Async tools, a Messages API feature that needs no beta header of its own, use a `status` field on that block with three values:

| `status` | State of the call |
| --- | --- |
| `running` | Still in progress, and open to more results |
| `completed` | Ended |
| `failed` | Ended with an error, the same as `is_error: true` |

Only `running` turns a call into an async one, which means a call that can receive further `tool_result` blocks, called late results, in later messages. The API reads the field and not the prose. A first result that says "still working" in its `content` but has no `status` is final, and that call takes no late results.

The other two values are usable outside async work. Any tool that your application runs can return `completed` or `failed` as its first result. Such a call doesn't require the wait tool, which is the `wait_20261101` entry in `tools` that a request needs once its messages contain a running or late result.

```json
{
  "type": "tool_result",
  "tool_use_id": "toolu_01",
  "status": "failed",
  "content": "The build could not start: the config file is missing."
}
```

`status` and `is_error` are mutually exclusive. A block that carries both is invalid under any combination of values, including `is_error: false`. A `failed` result follows the content rule of `is_error: true`: the `content` has to be text, and it can't be empty.

Batch processing is the exception to all of this. There, a `tool_result` block can't include `status` with any value, so a running result isn't possible.